The Ordinal connector for Claude ties Claude's access to the user's own account on Ordinal, a LinkedIn-first social media platform for B2B teams. Claude signs in through that Ordinal account. The marketplace listing also sets the scope: Claude acts only on workspaces that the user already has access to in Ordinal, so a workspace the user cannot reach is outside what Claude works on.